Last month a crossword-hint app's team took on reviewing flagged activity themselves, and now they want to hand it back. Their workspace runs on Claude Platform with Anthropic-managed storage, which is storage that Anthropic runs.

The control is a Claude Console setting labeled **Who reviews flagged cases?**, where the Console shows it. Selecting **Anthropic** turns on Anthropic Human Review, under which a small, specialized team at Anthropic can review what automated safety monitoring finds. Selecting **My organization** turns it off. The crossword team therefore changes the answer to **Anthropic**. A change to Anthropic Human Review takes up to 2 hours to apply, in either direction, so they shouldn't treat the handover as complete until that time has passed. The choice doesn't exist for workspaces on Enterprise Frontier Safeguards (beta), where Anthropic Human Review is always off.